Hackathon prototypes came easily to the product team at a pet-supply company, but now management wants something real customers can use. The team wonders whether guidance already exists for projects as ordinary as theirs.

For several common projects, it does. The Claude Platform use-case guides are in-depth production guides for building common use cases with Claude. They cover:

- **Commerce agent**: shopping and merchant agents built from an open-source blueprint.
- **Legal summarization**: summarizing legal documents to extract key information and expedite research.
- **Content moderation**: techniques and best practices for content filtering and general moderation.
- **Customer support agent**: intelligent, context-aware chatbots.
- **Ticket routing**: classifying and routing support tickets at scale.

The team matches each prototype to a guide. Its shopping helper maps to the commerce agent guide, its review filter to content moderation, and its inbox sorter to ticket routing.